**What organizations planned to build: agent types in the 2026 State of AI Agents Report**

The 2026 State of AI Agents Report, published on claude.com, asked respondents what types of AI agents their organization intended to build in the next 12 months. Research and reporting came first, chosen by 56% of respondents overall. Interest in it was stronger at larger organizations: 44% of startups and small and medium-sized businesses (SMBs) named it, against 57% of mid-market companies and 58% of enterprises.

Six other agent types followed. Supply chain optimization drew 49% of respondents, product development 48%, and financial planning and analysis 47%. Regulatory compliance was named by 41%, recruitment by 39%, and vendor procurement by 31%. The report interpreted this spread of plans as a shift toward treating AI agents as enterprise-wide infrastructure rather than as tools that belong to a single department, and it noted that organizations expected agents to expand well beyond engineering and IT.

The report also gives its reasons for seeing research and reporting as a high-leverage place to begin. This work spans every function and every level of an organization, so in the report's view it builds institutional comfort with agents before they are deployed in more sensitive or complex workflows. Organizations that succeed with research and analysis agents, the report argues, can set up governance frameworks, develop internal expertise and demonstrate return on investment (ROI). Those results then speed adoption for higher-stakes uses, and the report's examples are financial planning and supply chain decisions, two areas that also ranked among the top four agent types that respondents planned to build.